Sensitive brainstorming, a confidential strategy discussion, or simply a fresh start without earlier context are cases where a user may want Claude's help without drawing on or adding to what Claude remembers. The Claude app offers a mode for this that leaves existing memory and conversation history as they were. It does not override standard data retention settings for those who use memory on Team or Enterprise plans. Anthropic calls the mode Incognito chat.